**Two ways to go from `high` to `low`**

One option for an ongoing Claude API conversation is to rewrite the top-level `output_config.effort` on the next request. That can invalidate all of the prompt cache or some of it. The other option keeps the top-level value and appends `{"role": "system", "content": [], "output_config": {"effort": "low"}}`, which alters nothing earlier in the prompt and lets the cached prefix match. The second is preferred. It is called per-message effort, and it requires a supported model and the `mid-conversation-output-config-2026-07-01` beta header.